**The quality eval's role after a preserved-thinking fix**

The quality eval is the check on output quality in a Claude API preserved-thinking migration, for models such as Sonnet 5.5+. It is re-run after a fix under two conditions: the eval exists, and the fix is one of the behavior-affecting kinds. Clearing the attribution line (the `prefix_diff.py` line naming the history edit) does not protect a fix from this stage. If the eval moves, the fix is recorded and reverted. A fix made for safety is the exception and is not reverted on that ground.